**A reviewer left comments on a merge request that Claude Code opened for me last week. Can I find the conversation that created it without scrolling through everything?**

Yes. Open the session picker with `claude --resume` from the shell or `/resume` inside a session, then paste the request's URL into search. Claude Code finds the session that created it. This works for pull or merge request URLs from GitHub, GitHub Enterprise, GitLab, and Bitbucket.

Search mode also filters sessions by text. You enter it by typing `/` or any printable character other than `Space`, `j`, or `k`. Those three are excluded because `Space` previews a session while `j` and `k` move through the list. Press `Esc` to leave search mode.